A developer with an individual Claude Console account who wants to pull Claude Code usage metrics programmatically has a prerequisite to handle. Setting up an organization comes first, through the Console's Organization settings page (`platform.claude.com/settings/organization`). The reason is that individual accounts are unable to create an Admin API key, a credential used to call the Claude Code Analytics API.